**Code review nit: a teammate wrote `"mount_path": "src/main.py"` for a session file. Leading slash or no leading slash?**

Add the slash. In Claude Managed Agents (beta), `mount_path` says where an uploaded file is placed in the session's sandbox, and it should be an absolute path, meaning one that starts with `/`. The corrected Python SDK entry for the `resources` array is:

```python
{"type": "file", "file_id": "file_ghi789", "mount_path": "/src/main.py"}
```

Absolute form doesn't mean the file lands at the top of the sandbox's filesystem. The path is still rooted under the uploads directory, so this file ends up at `/mnt/session/uploads/src/main.py`.